Suppose an Apple-platform app should behave differently for each person who signs in. The token that the app uses to call Claude can't help with that if it came from attestation, because it contains nothing about the end user. What gets verified is the app itself, so the per-user handling has to be written in your own app code. This limit applies to App Attest authentication, the `.appAttest` mode of Claude for Foundation Models, a Swift package in beta.